**SuiteQL tools in the NetSuite listing for Claude**

`ns_runCustomSuiteQL` and `ns_getSuiteQLMetadata` are the two SuiteQL tools in the NetSuite listing of the Claude marketplace. The first name refers to running custom SuiteQL, and the second to getting SuiteQL metadata. They belong to a listing that describes itself as a way to connect Claude to NetSuite and use AI to query and analyze NetSuite data.